A ceramics studio's kiln-scheduling agent was set up to chat only, with no tools turned on. Now its developer wants it to keep firing notes from week to week and has attached a memory store, the beta Claude Managed Agents feature for text that persists across sessions. One piece is still missing.

An attached store appears as a directory mounted inside the session's sandbox. The agent reads and writes memories there with the same file tools it uses for the rest of the filesystem. Those interactions require the agent toolset, which has to be enabled during agent creation. The developer therefore creates the kiln agent with the toolset enabled and attaches the store when starting a session.

Amazon Bedrock is the exception to this picture. It mounts no directory in the sandbox, and the agent reaches the store through memory tools that the service runs.